**Lesson: what a Claude Managed Agents session takes from its environment**

Containers for Claude Managed Agents are described once and reused. The description is called an *environment*: a configuration template from which containers are spun up in Anthropic's infrastructure. Creating a session requires an `environment_id`, so the environment has to exist first. Scaling, container lifecycle and work orchestration are handled by Anthropic, and the developer supplies the configuration.

Because an environment is a template, an application can keep several. Work that differs in its tooling is the usual reason: data visualization needs one package set, web development needs another, and each can have its own environment.

The template also sets outbound network access (egress). There are two policies:

- `unrestricted` allows full egress, with one exception: a general safety blocklist still applies.
- `limited` starts from denial, and access exists only where the configuration opts in.

This TypeScript call creates a `limited` environment with all three opt-ins in use. It goes through the SDK's `beta` namespace, and the SDK adds `managed-agents-2026-04-01` automatically.

```ts
const env = await client.beta.environments.create({
  name: "my_env",
  config: {
    type: "cloud",
    networking: {
      type: "limited",
      allow_package_managers: true,
      allow_mcp_servers: true,
      allowed_hosts: ["api.example.com"],
    },
  },
});
```

Only `type` is needed to select the policy. `allow_package_managers`, `allow_mcp_servers` and `allowed_hosts` are each optional, and a boolean flag that is left out stays `false`.

**Check your understanding.** A developer writes `networking: { type: "limited" }` and nothing more. Can the container reach npm? It cannot: `allow_package_managers` defaults to `false`, and no hosts are listed. Would switching to `unrestricted` open every destination on the internet? It would not, since the safety blocklist remains in force under that policy.